A sign-in connection, the lasting link between an OAuth app and a user's Claude account in the Sign in with Claude beta, responds to a repeat sign-in according to whether offline access is included. This applies to sign-ins that ask only for sign-in scopes. With offline access, the connection's ID stays the same, the new scopes are applied, and the earlier tokens end, so the app should store just the user's newest refresh token. Without offline access, neither the connection nor its tokens change.